A release engineer runs Claude Code from a nightly script. He wants every helper that Claude delegates to during those runs to end its report with a list of files examined, and he doesn't want to edit a dozen definition files.

Those helpers are subagents, each with its own system prompt. In non-interactive mode, the `--append-subagent-system-prompt` flag adds his text to the end of every subagent's system prompt:

```bash
claude -p --append-subagent-system-prompt "End your report with a list of the files you examined." "Review my changes"
```

The text also reaches nested subagents. The one exception is a forked subagent, which reuses the conversation's own prompt and so doesn't get the appended text. The flag requires Claude Code v2.1.205 or later, so he should check which version is installed on the machine that runs the script.